**A linking attempt, stage by stage**

Linked billing in Claude Platform OAuth creates a *connection*, the record that ties a customer's Claude organization to one of an app's user profiles. An organization holds at most one connection to a given app at any moment, and each of the app's profiles holds at most one too. An attempt to link past either limit returns `user_profile_already_linked`, and no new connection is made. The stages below show where the conflict becomes visible.

**Stage 1: the pushed authorization request.** This request succeeds even when the organization or profile is already taken, so the app gets no early warning.

**Stage 2: the approval page.** If the chosen organization is already connected through another of the app's profiles, `auth.claude.com` asks the person to contact the developer and quote `user_profile_already_linked`. If the profile sent is linked to an organization the person can't approve for, the page may have no organization to offer.

**Stage 3: the redirect.** A person who returns to the app brings `error=user_profile_already_linked` with the app's `state` value. For a profile linked to an organization the person can't approve for, the redirect carries either that code or `access_denied`, so the handler should expect both.

**Stage 4: the code exchange.** A conflicting connection created after the approval surfaces here, as a `user_profile_already_linked` error from the token endpoint.

**Stage 5: billing.** On the Claude API, the beta header `user-profiles-billing-2026-10-01` is required only on requests that send `billing_policy`.

Claude Platform OAuth is a Beta Service, meaning prerelease software. Its endpoints, parameters and behavior can change during the beta, and it might not be suitable for production use.